# Help desk reply: RBAC, spend limits and analytics for a Claude Enterprise organization

**Ticket.** "We are a Claude Enterprise organization using the Anthropic TypeScript SDK. I want a dashboard that shows our custom roles, our spend limits and our costs. A friend at a company with a Console organization manages spend limits with her `sk-ant-admin` key. Should I get one of those?"

**Reply.** An `sk-ant-admin` key is the wrong credential for the Claude Enterprise endpoints. Current SDK releases expose them under `client.beta.organization`:

| Accessor | What it covers |
| --- | --- |
| `.rbac_groups` | RBAC groups |
| `.rbac_roles` | RBAC roles |
| `.spend_limits` | Spend limits |
| `.analytics` | Claude Enterprise Analytics API |

Your organization calls these with a scoped key. Only ask one person for it: your primary owner creates the key in claude.ai and gives it the scopes that match the endpoints you plan to call. For reading custom roles, that scope is `read:members`.

Your friend's setup fits an early-access preview. Under it, some Console organizations can use their admin credential to set, read, list and delete spend limits on their organization and workspaces. It is a preview, it covers only some Console organizations, and it does not change which key a Claude Enterprise organization uses.

On costs, take care with the `.analytics` accessor, because two separate APIs share it. One is the Claude Enterprise Analytics API from the table. The other is the Usage and Cost Analytics API, found at `.analytics.usage` and `.analytics.cost`, which serves Claude Enterprise and Console organizations alike. Your dashboard's cost panel belongs on `.analytics.cost`, and your friend's organization can use that same API even though the Claude Enterprise Analytics API is meant for organizations like yours.